At large volumes, a backend handling offline audit or QA (quality assurance) transcripts should take in results through a webhook and a queue rather than polling synchronously. The exact wording of the preference is "webhook + queue ingestion instead of synchronous polling for large volumes." It is one of the recommendations for Zoom Scribe batch mode in the compliance and QA scenario of the `scribe` skill, part of the partner-built Zoom plugin for Claude.